Learning how a legal practice works and managing its matter workspaces at the practice level are tasks that Claude for Legal's ip-legal, litigation-legal, privacy-legal and product-legal plugins all share. Anthropic gives them the same command names in each plugin: `cold-start-interview` for the learning step and `matter-workspace` for the workspaces. The invocation joins a slash, the plugin name, a colon and the command, in the form `/<plugin>:<command>`:

```
/litigation-legal:cold-start-interview
/product-legal:matter-workspace
```